**Eight files and 150,000 bytes**

A ninth different file pulled in with an `@` line is over the limit, and so is any file that would bring the combined size of the instructions to 150,000 bytes. These are the include limits for the root `REVIEW.md` in Code Review, Claude Code's pull request reviewer, and the byte total covers `REVIEW.md` itself plus everything it includes. None of a file that hits the size limit is applied, since it is dropped entirely instead of truncated. The number of lines skipped under either limit appears in the check run.